Asking agents not to run expensive operations is not how the Claude Code Migration Kit prevents them; it uses configuration. The bans, called denies, must already be in force when Step 2's pilot run begins, so a person installs them ahead of prompt 03. They hold through Step 4 (prompt 05), and the test denies come back on for the fix loops in Step 6. The file being installed is `templates/settings.json`, placed in the target repo as `.claude/settings.json` and explained in `templates/settings.README.md`.